**Running `claude -p` with `--permission-mode acceptEdits`. File edits go through, but my other shell commands don't. Why?**

That's the expected scope of the mode. Under `acceptEdits`, Claude Code lets Claude write files with no permission prompt and auto-approves common filesystem commands such as `mkdir`, `touch`, `mv`, and `cp`. Commands in the read-only command set also run. Any other shell command, and any network request, still requires an `--allowedTools` entry or a `permissions.allow` rule.

For example, this run pairs the mode with a rule for `git commit`:

```bash
claude -p "Apply the lint fixes and commit them" \
  --permission-mode acceptEdits --allowedTools "Bash(git commit *)"
```

The actions that no permission mode auto-approves still apply under `acceptEdits` as well.